**Q: I'm new to Anthropic's claude-agent-sdk-demos repo. What does the Excel demo's spreadsheet skill actually cover?**

The Excel demo agent ships with a skill called `xlsx`, defined in `excel-demo/agent/.claude/skills/xlsx/SKILL.md`. It handles spreadsheet creation, editing and analysis, with support for formulas, formatting, data analysis and visualization. The file types it names include .xlsx, .xlsm, .csv and .tsv.

According to its description, Claude should turn to the skill in five situations:

1. Creating new spreadsheets with formulas and formatting.
2. Reading or analyzing data.
3. Modifying existing spreadsheets while preserving formulas.
4. Doing data analysis and visualization in spreadsheets.
5. Recalculating formulas.